Two colleagues at a property management company use Claude Cowork with M365 on Claude Enterprise. One is asked to confirm every time Claude reaches into it, and the other never is. Their admin recently created a role for the first colleague's team.

Custom roles control connectors, the links between Claude and work tools, per group, and their starting values differ:

- Roles that were already in place were set to "Always allow" on every connector, and nothing changes until an admin narrows them.
- A role created now starts at "Needs approval", where members confirm each call.

The admin can see which value applies by checking each role's Connectors tab. A third case covers staff on a built-in role: they see every connector enabled org-wide, subject to the organization's tool policies for each connector.